**`thread_fingerprint_mismatch` and `thread_unsupported_request` under the SDK helper**

`thread_fingerprint_mismatch` and `thread_unsupported_request` are error codes of message threads, the beta feature that stores a Messages API conversation server-side. The first is a 400 raised when a fixed field such as `model` changes within a thread. The second means that the API refuses to thread the request. By default the SDK message thread helper passes both up to application code. Creating it with `continue_unthreaded` alters the handling of the second: the refused turn and every later one are sent without the `thread` field.